Near the end of the month, the owner of a small design studio has three worries: some clients have not paid, wages are due soon, and spending seems higher than usual.

She can put all three to the QuickBooks in Claude plugin, launched by Anthropic with Intuit on December 8, 2026. For the unpaid work, she can ask who is late on an invoice and have a reminder email drafted; Anthropic suggests "Which customers owe me money?" For wages, she can check whether there is enough cash to cover payroll and bills by asking "Can I cover payroll this month?" For spending, she can request her profit and loss or cash flow and then dig into anything that looks off. Anthropic calls "Why did my expenses go up this month?" a good place to start.